**JIT provisioning with multiple identity providers in Claude**

Just-in-time (JIT) provisioning is one of the modes a Claude child organization can choose under **User provisioning**, alongside SCIM directory sync. When the parent organization has multiple identity providers (SSO applications), JIT takes a person's role from the mappings of the identity provider they last signed in through. Multiple identity providers is in beta for parent organizations enrolled in centralized management, on Enterprise plans and Claude Platform.